**I do employment and labor work. Paxton Legal Research in Claude only covers court opinions, right? I'd still have to go elsewhere for agency decisions?**

Its coverage is broader than court opinions. Through Paxton Legal Research, a connector on the Claude marketplace, Claude can search U.S. statutes, regulations, rules and case law, along with indexed EEOC and NLRB decisions. Pay attention to the word "indexed": for those two agencies, the search reaches the decisions that Paxton has in its index. For your practice area, that means case law, the governing statutes and regulations, and indexed EEOC and NLRB decisions can all be searched from Claude with the same connector.